A report meant to show only a handful of plugins can end up printing the entire list. This happens with the Claude Enterprise Plugins API when the SDK or the `ant` CLI retrieves further pages by itself: the number the developer supplied sized each page and did not bound the overall result count. The setting involved is `limit`, which appears as `Limit` in the C# and Go SDKs and as `.limit()` in the Java and Rust SDKs.